A freelance programmer wants to make a spoken adventure game for his nephew, and he also tends to talk through bugs aloud while working alone. Two project ideas in the ElevenLabs <> Claude cookbook, in the anthropics/claude-cookbooks repository, fit these interests. The cookbook offers them as things to build after getting comfortable with its voice assistant.

For the game, the Interactive Storyteller is a choose-your-own-adventure format in which Claude narrates the story and responds to the player's spoken choices, with different voice characters for each role.

For his working habit, the Hands-Free Coding Assistant lets a developer describe code changes, bugs or features verbally while both hands stay on the keyboard. The cookbook calls this idea "Perfect for rubber duck debugging or pair programming solo."